**Claude Managed Agents on Claude Models on Google Cloud (Anthropic managed): who decides who gets in, and how far does one grant reach?**

Google Cloud IAM controls access on that platform, where Managed Agents is in beta. The reach of a grant is the whole Google Cloud project: an IAM role applies to every workspace in the project where it is granted. If a project contains a billing workspace, a support workspace and a research workspace, a role granted in that project covers all three. When vaults or workloads have different trust levels, keep them in separate Google Cloud projects. IAM also has a limit as a control: revoking access does not stop a running session or a scheduled deployment.